**Do I restart or resync anything after editing the metadata?**

*About two minutes ago I published split metadata for our Claude Enterprise MCP tunnel, both the authorization server's document and the MCP server's protected-resource document. Is there a refresh button?*

What comes next depends on the MCP server's connector. If one already exists and doesn't use **Tunnel OAuth configuration** (the connector setting that holds the OAuth URLs), leave it alone and wait 5 minutes. Claude then reads the metadata again at the next sign-in.

If the server has no connector yet, ask an Owner to add one with **Tunnel OAuth configuration** off.

Waiting doesn't cover a connector that has the setting on. An Owner has to remove that one and add it again with the setting off, and members have to connect again.